The Default Attack Surface Reduction stage of the Claude Security plugin's attack-surface-analysis skill says that the severity of individual bugs found in candidate code is not the point. Candidates are pieces of code reachable in the default configuration but unused by default functionality. In the skill's words, "even a low-severity bug in experimental code underscores that such code should not be reachable without explicit enablement."